"If my agent keeps notes from one conversation to the next, what checks whether those notes are right?" The question comes from a solo developer building a research assistant for a small publishing house on Claude Managed Agents. He also wonders whether anything can add to what the agent has saved while no editor is working with it.

Dreaming is the answer that the Code with Claude session on memory and dreaming gives. According to that session, dreaming in Claude Managed Agents does two jobs on memory: it verifies it and it enriches it. The timing is between sessions. Verification speaks to his worry about accuracy, and enrichment speaks to his question about adding to what is stored. The session presents dreaming together with memory as what turns Claude Managed Agents into self-learning systems.